# Design note: ask, deny or run — three permission changes in Claude Code 2.1.309

Claude Code 2.1.309, released October 22, 2026, changed how three kinds of shell command are handled. Each ended up with a different outcome.

**`sed -i` became an ordinary Bash command.** Earlier versions showed a simulated file-edit preview for it. The release replaced that with the standard Bash prompt, and the approved command runs as written. One consequence matters before approving: `/rewind` no longer restores a `sed -i` edit, which puts it in line with other edits made through Bash.

**Dangerous `rm` and `rmdir` commands became immediate denials in one setting.** In bypass permissions mode in the Desktop app and VS Code, these commands used to raise a prompt. The release made Claude Code deny them at once and supply a rewrite hint. The stated purpose was to let unattended sessions keep going rather than wait on a prompt.

**Sandbox-excluded commands gained a prompt.** Settings can exclude commands from the sandbox. While the sandbox is enabled but cannot run, those commands began asking before writing to the paths on the sandbox's write list. The unsandboxed fallback is refused under that same condition.

| Command | Condition | Result since 2.1.309 |
|---|---|---|
| `sed -i` | Run through Bash | Standard Bash prompt; runs as written; not restored by `/rewind` |
| Dangerous `rm`, `rmdir` | Bypass permissions mode, Desktop app or VS Code | Denied at once with a rewrite hint |
| Command excluded from the sandbox | Sandbox enabled but cannot run | Asks before writing to write-list paths |